**My MCP server has grown to several similar tools, and honestly each one formats its results a bit differently and repeats some of the same code. My guess is that the mcp-builder skill's Python checklist would flag that. Am I right?**

You are, and three separate items in the Implementation Quality group apply. Anthropic's mcp-builder Python MCP guide requires return types to be consistent across similar operations, so comparable tools should not hand back differently typed results. It requires outputs to be properly validated and formatted. It also requires common functionality to be extracted into reusable functions. The guide's best practices are blunt on that last point: never copy-paste similar code between tools, and extract logic into a function if you find yourself writing it twice. Pagination, filtering, field selection and formatting are named as operations that should be shared.